Midway through a normal Claude Messages API request, the server can stop to condense the earlier conversation and then keep going with its reply, working from the shorter context it just created. What sets this off is the input reaching a token threshold that the developer configured on the request. Claude Platform calls this beta behavior threshold compaction, the automatic kind of compaction.